The advisor is one of two roles in a common Claude multimodel pattern, and its partner is the executor. Its job is to take on the hard decisions that the executor escalates. Escalation runs in one direction: the executor sends a difficult question up, and the advisor is the model that receives it. On Claude Platform this executor-and-advisor arrangement is a multimodel strategy, meaning a lower-cost model is paired with a frontier model so that most tokens are billed at the lower rate.